`import httpx2 as httpx` is the line to write when code that uses the Anthropic Python SDK, version 1.0 or later, imports the HTTP library itself. The alias binds the name `httpx` to `httpx2`, the library that this Claude API SDK is built on. Objects from the actual `httpx` package, including `httpx.Timeout`, `httpx.Client`, transports and limits, are rejected or fail at request time.

```python
import httpx2 as httpx
```